`ClaudeError` is the type that reports authentication failures in Claude for Foundation Models, a beta Swift package that connects Apple's Foundation Models framework to the Claude API. The case is `ClaudeError.missingCredential`, or `ClaudeError.attestationFailed` when the app authenticates with App Attest, Apple's service for proving that a build is genuine. Timeouts use Apple's type instead: a request past the configured timeout surfaces as `LanguageModelError.timeout`. Other API errors, such as an invalid request or a permission error, have no public type to match, and their API message is in `localizedDescription`.